A dashboard that shows every vault a product has kept on record, active and retired alike, needs more than the default list call in Claude Managed Agents (beta). By default, listings of vaults (per-user credential collections) and of the credentials inside them contain only records that have not been archived. They arrive in pages, beginning with the newest entry, so the dashboard has to page through the results to see older ones. To get the archived records as well, add `include_archived=true` to the list request.